Getting a newer native Zoom SDK into an app begins with a sign-in at marketplace.zoom.us, the Zoom Marketplace, where the new SDK is downloaded. The downloaded files take the place of the SDK files already in the project, linker and framework settings are adjusted only where necessary, and the project is then rebuilt. This is the native upgrade path laid out in the SDK Upgrade Guide, a reference file of the partner-built Zoom plugin for Claude in the knowledge-work-plugins GitHub repository.